Reading the prompt of her Claude-powered pub-quiz question writer after a dozen tuning rounds, a developer finds lines like "be thoughtful about difficulty" and "aim for great questions." The one hard rule, that each question has a single correct answer, is buried among them.

This buildup is a known failure mode of eval hill-climbing, the loop of editing an app and re-scoring it against a fixed eval. Left alone, prompts collect a sediment of vague, unfalsifiable advice, meaning lines that no output could be shown to violate. The sediment does harm in two ways: it costs tokens, and it dilutes the instructions that matter.

The remedy is a de-fluff pass in every round, as a regular part of the loop. She cuts the two vague lines now, and from here on she checks the prompt for such advice each round.